A log-analysis tool on a self-hosted Claude Managed Agents server sometimes stops printing before the agent finishes. Its developer copied the first event stream example for the hosted service, which closes the stream at any pause.

A pause isn't always the end of a turn. A `session.status_idle` event whose `stop_reason.type` is `requires_action` means the session is waiting on a tool call. This Python SDK loop keeps reading then:

```python
import os

from anthropic import Anthropic

client = Anthropic()
session_id = os.environ["SESSION_ID"]

with client.beta.sessions.events.stream(session_id) as stream:
    client.beta.sessions.events.send(
        session_id,
        events=[
            {
                "type": "user.message",
                "content": [{"type": "text", "text": "Summarize the errors."}],
            },
        ],
    )

    for event in stream:
        match event.type:
            case "agent.message":
                for block in event.content:
                    if block.type == "text":
                        print(block.text, end="")
            case "session.status_idle":
                if event.stop_reason.type != "requires_action":
                    break
            case "session.status_terminated":
                break
```

Custom tool calls and confirmation requests still need an answer from her code.